“No Claude usage found in Microsoft Foundry for this subscription” asks you to confirm that this Azure subscription is one where you use Claude. Claude Platform's Verification Portal shows it after verifying the subscription without linking it. With no Claude model deployed there, deploy one and link again. With a model already deployed, contact your account team. These steps don't apply if your own customers use Claude through your product; in that case, skip relinking and go to the account team. The Azure setup stays as it is.